An infrastructure team writes its alert-routing service in Go. A developer wants Claude to condense noisy alerts into a single paragraph, with the calls going through Amazon Bedrock. Her first idea was to hand-build the HTTP requests because she assumed no Go client covered Bedrock.

Anthropic's client SDKs support Bedrock, and the Go SDK has a `bedrock` package for it. To call Claude on the `bedrock-runtime` endpoint, which serves the `InvokeModel` and `Converse` APIs, she installs:

```bash
go get github.com/anthropics/anthropic-sdk-go/bedrock
```

She also needs an AWS account with programmatic access and working credentials, which `aws sts get-caller-identity` verifies. If the service later follows the Go example that lists the available Bedrock models, it requires AWS's own client as well, installed with `go get github.com/aws/aws-sdk-go-v2/service/bedrock`.